**A `tool.call` hook that refuses `git push --force`**

This JavaScript `tool.call` hook for a Claude Code mod refuses Bash or Monitor calls that run `git push --force` and sends every other call on with `next(e)`. Its regular expression is limited: other spellings, such as `git push -f`, get through. The `?? ''` fallback is there because a Monitor call that watches a WebSocket carries no `e.command`.

```javascript
on('tool.call', { tool: ['Bash', 'Monitor'] }, async ($, e, next) => {
  if (/git push .*--force/.test(e.command ?? '')) {
    return { deny: 'Force pushes are not allowed in this repository. Push to a new branch instead.' }
  }
  return next(e)
})
```